Priyanka manages desktop software for a publisher. Editors want Claude to look through Outlook and Teams, researchers want current web results, and developers want help with pull requests on the company's GitHub Enterprise Server.

Claude Desktop on third-party (3P) deployments bundles three built-in MCP servers that match these requests. Each is selected by its `server` value in a `managedMcpServers` entry:

- `microsoft365` reaches Outlook mail and calendar, OneDrive, SharePoint, and Teams through Microsoft Graph.
- `websearch` searches the web through Brave, Tavily, Exa, or a search endpoint that the organization hosts.
- `github` reaches repositories, issues, pull requests, and other GitHub data, on github.com or GitHub Enterprise Server.

Priyanka can serve all three groups with three entries and host no connector herself, provided that the devices run Claude Desktop versions that include these servers.